Without a "Contact Address" column, a contacts file cannot be imported into TRES Finance, and the user is shown the columns that were found alongside the ones expected. A file with no header row, meaning its first row has no recognizable column names, leads to a description of the expected format and a request to fix it. Both responses are defined in `tres-import-contacts`, a skill in the TRES Finance plugin for Claude Code.